**Can I put the Zoom UI Toolkit's chat in my own sidebar, or am I stuck with one fixed layout?**

You can place it yourself. The Zoom Video SDK UI Toolkit has two UI modes, as the Zoom plugin's pre-built video UI guide describes. Composite Mode is the easiest: a single call renders the complete video UI.

```javascript
uitoolkit.joinSession(container, config);
```

Component Mode is meant for custom layouts. It still begins with `joinSession`, then shows the controls, chat and user list in containers that you choose.

```javascript
uitoolkit.joinSession(container, config);
uitoolkit.showControlsComponent(controlsContainer);
uitoolkit.showChatComponent(chatContainer);
uitoolkit.showUsersComponent(usersContainer);
```

For a chat sidebar, pass the sidebar element as `chatContainer`.